A consumer-electronics comparison site uses Claude Opus 5 to draft buying guides. An editor asks the developer how recent a gadget can be before the model's own memory stops being a sound basis for the text.

Two published dates answer that, and for Claude Opus 5 they match. The reliable knowledge cutoff is May 2026, which is the date through which the model's knowledge is most extensive and reliable. The training data cutoff is also May 2026. Neither should be confused with the release date, July 24, 2026, which falls later.

For a phone launched in June 2026 or afterward, the developer should put the specifications into the prompt, since the launch lies past both cutoffs. If fresher built-in knowledge matters, Claude Opus 5.6, the current Opus model, has a reliable knowledge cutoff of Oct 2026.